A Helm release name affects how the Kubernetes objects of a Claude Enterprise MCP tunnel stack are named. Leave `mcp-tunnel` out of it, and the Deployment, Secret, and Job names start with `<release-name>-mcp-tunnel`. A release called `edge`, for example, yields names that begin with `edge-mcp-tunnel`. Anthropic's documented MCP tunnel commands don't find objects named that way, so keep `mcp-tunnel` in the release name, as in `mcp-tunnel-3`.